**What a refund of Claude Max, Ultra, or Team stops and what it leaves**

Before refunding a Claude Max, Ultra, or Team plan, check whether you have claimed API credits through it. The refund ends the arrival of new ones. Whatever balance you hold at that point remains available to use up to its expiration, though no refund is given for it. These rules cover the monthly API credits claimed on those three plans.